**Somebody changed our replica count outside Helm last week. Today the Helm upgrade of self-hosted Claude Managed Agents on Kubernetes stops with a conflict. Are the two related?**

They are if the conflict is on `.spec.replicas`. Helm reports that conflict when something other than Helm was the last to change the number of replicas, which matches what happened on your cluster.

Read the error and check which fields it lists. When `.spec.replicas` is the only field in conflict, run the same command again and add `--force-conflicts`. That condition matters: this fix covers the case where the replica count is the sole conflict, so confirm that no other field appears in the error before adding the flag.